OSError(-519) "Memory Capacity Exceeded" from `gap_advertise(adv_data=...)` on a Cardputer-Adv (ESP32-S3) appears whatever the payload shape once the NimBLE controller is wedged. The m5-onboard skill in Anthropic's cwc-makers plugin traces the cause to the background Flow-pairing BLE advertise that UIFlow starts under its default `boot_option=1`. The board then advertises with empty AD fields, and both iOS and the desktop Claude Buddy app filter it out. For BLE peripherals on this board, the skill requires a custom `main.py` and the NVS setting `boot_option=2`.